# Help desk reply: "The tool call succeeded, but my new cluster's log is empty"

**Question.** We added a second Kubernetes cluster to our existing Claude Enterprise MCP tunnel. A colleague used a connector's tool this morning. After lunch I searched the new cluster's `mcp-proxy` log and got nothing back. Is the install broken?

**Reply.** That result doesn't settle it. The search looks back only 2 minutes, so it has to run within 2 minutes of the call:

```bash
kubectl -n mcp-tunnel logs -l app.kubernetes.io/component=gateway \
  -c mcp-proxy --prefix --tail=-1 --since=2m | grep "request completed"
```

Confirm the container as well. `-c tunnel-client` belongs to the earlier connection check, and `-c mcp-proxy` belongs to this one.

Repeat the test with the roles lined up. A member of your organization signs in with **Connect** and asks Claude to use one of the connector's tools, while you, the engineer, read the log. An Owner adds connectors under **Organization settings > Connectors**, but servers that already have one are skipped for an additional install.

Pick out the line whose `request_host` holds the connector's hostname. Its `status` is the response from your MCP server:

| What you find | Meaning |
| --- | --- |
| `200` or `202` at the time of the request | The tunnel works |
| `401` ahead of sign-in | Expected |
| A different status, or no line for the call | Find where the request failed |

One successful call isn't enough when there are several clusters or hosts. Read the log on each and keep calling until every one shows a new line, except when your procedure names the install to test. The new install passes when its own log has `request completed` with `200` or `202`.